Supply only context that is needed, and get as much of it as possible served from cache: those two recommendations follow from the fact that Claude now reads more tokens per session. Anthropic gave this advice after concluding, from aggregate Claude Code data for March to September 2026, that developers were directing Claude at larger, more open-ended work. For such sessions, Anthropic said the cost effects of context engineering compound.